**Secrets and skill files missing after an import**

*Imported vault credentials, a deployment and a skill with the Anthropic Terraform provider. generated.tf has no secrets and no skill files. Why?*

Neither secrets nor skill files can be imported, so `terraform plan -generate-config-out=generated.tf` can't write them for you. You add them to `generated.tf` yourself.

Secrets belong in write-only arguments, which you can recognize by names ending in `_wo`. Look for those arguments on vault credentials and on a deployment's GitHub repository.

Skill files belong in the `file` blocks of each skill.

With those values supplied, run `terraform plan` to review the outcome, followed by `terraform apply` to finish importing.